**Sort these for me: which belong in `send_to_user`?**

*Claude Fable 5 agent. Candidates: (1) a generated function, (2) "now opening the next file", (3) a count of records migrated so far, (4) its thoughts on two approaches, (5) an answer to something the user asked mid-loop.*

Send 1, 3 and 5. `send_to_user` is a client-side tool whose input your app displays word for word while the agent keeps working, and it is meant for what the user must see exactly as written before the task finishes. A code snippet is a deliverable, the record count is a progress update with specific numbers, and the answer is a direct reply.

Item 2 is narration and item 4 is internal reasoning, so keep both out. Calling the tool too often for content that isn't user-facing defeats its purpose.